Claude Sonnet 5 and Claude Fable 5.1 each cost less per solved task than the version before them on Anthropic's SWE-bench Pro subset, where an agent works alone on one written coding task and tests check the result. At default effort, the step from Claude Sonnet 4.6 to Claude Sonnet 5 added 5 points and cost 16% less per solved task. The step from Claude Fable 5 to Claude Fable 5.1 held about the same score for 43% less. Scores on this subset are not comparable to the public leaderboard.